**Q: My code scans for `advisor_tool_result` blocks, and since moving to Claude Managed Agents it finds nothing. Where did the advice go?**

Look at the session's event stream. In Managed Agents, guidance from the advisor (beta), the model that the session's primary thread consults mid-turn, arrives there as thread events. It is not delivered as `advisor_tool_result` blocks in a response.

Those blocks are how the Messages API works: you add a tool of type `advisor_20260301`, the executor model emits a `server_tool_use` block, and the advice comes back in an `advisor_tool_result`. With an advisor set in an agent's `multiagent` block, your code should read thread events instead.